A team on Claude Opus 5.5 that wants reliable knowledge extending past June 2026 can get an October 2026 cutoff at the same base price, $4 / $20 per million input / output tokens. The context window stays at 1M tokens, synchronous max output stays at 128K, adaptive thinking remains always on, and effort still defaults to `medium` on the Claude API. The model offering this later reliable knowledge cutoff is Claude Opus 5.6.